**Where a retrieved cloud environment shows its network and package settings**

Network settings and package lists for a cloud environment are grouped under one field in the sample response that the Claude API gives for the beta Get Environment endpoint. A `networking` object holds the former, a `packages` object holds the latter, and the value `"type": "cloud"` beside them marks the environment as a cloud one. The object that contains all three is named `config`, so the paths to read are `config.networking`, `config.packages` and `config.type`.